Complex logic in a plugin hook, such as evaluating whether a file write follows project conventions, is best expressed as a written prompt:

```json
{
  "type": "prompt",
  "prompt": "Evaluate whether this file write follows project conventions: $TOOL_INPUT",
  "timeout": 30
}
```

Four of the nine hook events support this form: PreToolUse, UserPromptSubmit, SubagentStop and Stop. The recommendation comes from the component schemas of the create-cowork-plugin skill in Anthropic's anthropics/knowledge-work-plugins repository, which call it a prompt-based hook.